An MCP server configured in the Enterprise Admin Console can be invisible to members in Claude for Excel, PowerPoint, Word, and Outlook, with no reason given by the console or the add-in. That happens to any server the add-in doesn't use, which includes three built-in ones: "GitHub", "Web search", and "Microsoft 365". If the add-in is left with no server it can use, members see "No connectors available" or find no "Connectors" menu at all.